A founder building a tool that helps people make their own apps wants to hear from a company that already put an AI model in front of its users, including whether it made work faster or the code better. The on-demand webinar "Building for production ready use-cases: How Lovable scales with Claude," from Anthropic and Lovable, addresses that. Lovable, which Anthropic's webinar page calls a leading app development platform, shares its real-world journey of implementing Claude in production for its users. According to the page, that account includes measurable improvements in two areas: development velocity, or how quickly software gets built, and code quality. The description of those gains as measurable comes from Anthropic's page. Lovable's featured speaker in the session is Alexandre Pesant, its AI Lead.